Skill activity on Claude Enterprise is counted in a different unit depending on the product. For claude.ai chat the unit is the conversation, reported as `distinct_conversation_skill_used_count` inside `chat_metrics`. For Claude Code, Cowork and Office Agent the unit is the session, reported as `distinct_session_skill_used_count`. That session count appears in `claude_code_metrics`, in `cowork_metrics`, and in each of the four objects under `office_metrics`: `excel`, `outlook`, `powerpoint` and `word`. All of these objects belong to rows of the beta Get Skill Usage response at `/v1/organizations/analytics/skills`.